**Glossary of thread-control terms for Claude Managed Agents multiagent sessions**

These entries cover multiagent sessions in Claude Managed Agents, a beta feature (header `managed-agents-2026-04-01`, which the SDK sets automatically), where a coordinator agent delegates work to subagents.

**Thread.** A context-isolated event stream with its own conversation history. The client watches the primary thread, and each subagent works in a child thread identified by a `session_thread_id`.

**Intent (under the `auto` tool permission).** What the server treats as the client's wishes when it decides on a tool call. Exactly two things qualify, both sent on the primary thread: the text of `user.message` events and the description in a `user.define_outcome` event. Intent is not the only input, though. The server can read other text in the session, and that text can sway a decision, including toward letting a call through.

**Delegation message.** The coordinator's instructions to a subagent. However faithfully it paraphrases the client, it is not intent under `auto`. Nothing in a subagent's thread is, and the client posts no messages in that thread. It remains session text that the server may read and be influenced by.

**`requires_action`.** The state of a thread parked on a pending tool call, such as an approval or a custom tool result. For archiving it counts as idle, so the thread can be archived without an interrupt. Only a running thread has to be interrupted beforehand. A workflow run's thread (from dynamic workflows) is excluded: it cannot be archived while the run is open.

**Interrupted tool result.** The error result placed on every pending call when `user.interrupt` reaches a child thread blocked on `requires_action`. Its text is `"Tool execution was interrupted before completion. Please retry."` Workflow run threads are governed by separate interrupt rules.